**Q: Which published guidance does Anthropic's policy-starter skill point to for a US organization, and which for a UK one?**

The policy-starter skill, in the ai-governance-legal plugin of the claude-for-legal GitHub repository, adapts its draft AI usage policy from published model policies that it lists by jurisdiction. For the US it names ABA Formal Opinion 512, state bar guidance, the ILTA model policy, CLOC templates and peer firms' published AI policies. On state bars, the skill says that CA, FL, NY and TX all have published AI guidance. The UK list has four entries: the Solicitors Regulation Authority risk outlook, Law Society AI principles, ICO AI guidance and Bar Council guidance. Which list applies comes from the `## Regulatory footprint` in the team's practice profile, the plugin's configuration file.